To tell what passed uninspected under fail open Inference hooks handling, check whether the Claude Compliance API entry has an `event`. The value `"file"` marks an uploaded file, while no value covers either the prompt or the tool calls. To link the entry to the endpoint call, if one was made, use `request_id`, Anthropic's identifier that the call carried under the same name. These fields belong to `inference_hooks_request_failed_open` activities from `GET /v1/compliance/activities`.